**Who can get Enterprise Frontier Safeguards, and on which platforms?**

As of Anthropic's November 23, 2026 announcement, Enterprise Frontier Safeguards (EFS) is in public beta for eligible enterprise customers, for the organization's internal use only. It is offered on four platforms: the Claude Platform, Claude Platform on AWS, Amazon Bedrock, and Claude on Google Cloud. Support in Microsoft Foundry was described as coming soon on that date. Organizations with HIPAA readiness turned on can't get EFS.